"Designing with Claude: from prompt to production" was a Code with Claude session about Claude Design. It covered how a small team built that design tool, which, in Anthropic's description, ships work in the user's brand and takes it from prompt to production. The prompt in this case is the user's plain-language description of what they want designed.